**New to the Anthropic Python SDK here. I called Claude to classify a ticket and expected a string, but `message.content` is a collection of blocks. How do I get the text?**

Look for the first content block whose `type` is `text`, and read its `text` attribute. Anthropic's ticket routing example does this in one expression on the `message` returned by `client.messages.create()`:

```python
summary_and_intent = next(
    (block.text for block in message.content if block.type == "text"), ""
)
```

The generator skips blocks of any other type, and `next()` takes the first match. Its second argument, the empty string, is the fallback when the response contains no text block. The resulting `summary_and_intent` string is what you then search for the ticket's summary and intent label.